# Meeting minutes: Claude Opus 4.7 without thinking on Microsoft Foundry

*An illustrative meeting of a team that runs a text-tagging service.*

**Item 1: current state.** The service calls Claude Opus 4.7 through the Messages API on Microsoft Foundry (hosted on Anthropic), with thinking turned off so that tags come back with no reasoning first. That platform lists ten models for the feature, as do the Claude API, Amazon Bedrock (bedrock-runtime), Claude Platform on AWS and Claude Models on Google Cloud (Anthropic managed and Google managed). Seven of them are Claude Opus 4.8, Opus 4.7, Opus 4.6, Opus 4.5, Sonnet 5, Sonnet 4.6 and Haiku 4.5. The other three, Claude Opus 5, Haiku 5.5 and Sonnet 5.5, qualify only at `high` effort or lower.

**Item 2: proposal to use Microsoft Foundry (hosted on Azure).** Marek pointed out that this option has the shortest list, with six models: Claude Opus 4.8, Sonnet 5 and Haiku 4.5, plus Opus 5, Haiku 5.5 and Sonnet 5.5 at `high` effort or lower. Claude Opus 4.7 isn't on it, and neither are Opus 4.6, Opus 4.5 or Sonnet 4.6. A move would require a different model.

**Item 3: which value to send.** Dana noted that the candidates differ. Claude Haiku 5.5 and Claude Opus 5 take `disabled`, and Claude Sonnet 5.5 takes `between_tools`.

**Item 4: later upgrades.** Code that turns off thinking fails on a model that always thinks, such as Claude Sonnet 5.6. Low effort works on both kinds of model.

**Actions.** Marek compares Claude Opus 4.8 and Claude Haiku 5.5 on the tag set. Dana measures whether `low` effort is fast enough to replace thinking off.